**Forum thread: "Why do my handoff notes from Claude Fable 5.2 read like a telegram?"**

**Question.** I heard that early testers rated Claude Fable 5.2's writing above Claude Fable 5.1's and about as clear as Claude Opus 5.5's. My deployment agent's handoff notes are a stack of disconnected fragments. What am I missing?

**Accepted answer.** The ratings are as you heard them, so check your prompt for hard style limits. Claude Fable 5.2 follows writing rules closely, and something like "one instruction per sentence, in 20 words or fewer" can produce exactly that choppiness. Strip out the rules you no longer need first.

After that, add Anthropic's `# Communicating clearly` text to the system prompt. It is intended for final reports and handoffs, where the reader usually missed the tool calls and files behind a long run. It describes that reader as intelligent, short on context, and possibly switching in from other work, so messages should generally make sense without any digging. This passage from it addresses your symptom:

```text
Use a paragraph of flowing prose where ideas connect, and keep bullets for lists of separate items. Leave out unnecessary details unless the reader asks and practice concision, but do ensure that your messages have the key context.
```

**Follow-up.** Doesn't that text ask for short sentences too?

**Reply.** It asks the model to write *mostly* in the style of ASD-STE100 Simplified Technical English: short sentences with one idea each, active voice, and the same word for the same thing. It sets no word count. It also asks for key points up front, for progressive disclosure so that early lines don't depend on later ones, and for plain descriptions in place of terms or abbreviations invented during the work. Make the prompt change in new conversations only.